**Q: I'm new to skills and have been poking around Anthropic's claude-code-playground repository. Is there a more official place to see examples, and maybe a written spec for the format?**

Yes, and both are in the same place. The skills README of anthropics/claude-code-playground points readers to a separate GitHub repository, anthropics/skills, for the official example skills and for the Agent Skills spec:

https://github.com/anthropics/skills

The playground's own `skills/` directory serves a different purpose. It collects skills that the Anthropic DevRel team uses itself and shares as-is, in a repository whose README states that it is not an official Anthropic product.